**There's a `programs.edc` field next to `programs.efs`. Should we monitor both for our customers?**

Monitor only `programs.efs`. The `programs.edc` field on a Claude Platform user profile reports Enterprise Data Controls, which a platform can't offer to its customers. It has no role when you track customers under Enterprise Frontier Safeguards (EFS), even though the names look alike.

Everything about a customer's EFS state, meaning the overall status and the status of each feature, is in `programs.efs` (`Programs.Efs` in C# and Go). You read it by retrieving the customer's user profile with `GET /v1/user_profiles/{id}`.